**Which tools does the 55ip connector expose to Claude?**

The J.P. Morgan Asset Management (55ip) connector for Claude provides four tools:

```
generate_proposal
generate_proposal_pdf
get_proposal_results
get_proposal_status
```

All four names refer to a proposal. In this connector, advisors generate personalized Tax Transition Proposals, which illustrate scenarios for moving a client's existing holdings into a new investment strategy, and the workflow allows a PDF to be created from the results. None of the four tools creates transactions, because the 55ip MCP generates proposals only. The connector, listed in the Claude marketplace on claude.com, is for existing 55ip clients only.